The `tool_result` block should be the only content of the user message that answers a `tool_use` block in the Claude Messages API, and its `tool_use_id` matches the call's `id`. A text block placed right after it can cause an empty `end_turn` response: the history shows user text after every tool result, so Claude ends its turn to follow that pattern. The correct shape in Python, for a request to a model such as `claude-opus-5-6`:

```python
{
    "role": "user",
    "content": [
        {"type": "tool_result", "tool_use_id": "toolu_123", "content": "6912"}
    ],
}
```